**`credential_host_not_allowed`: message and fix**

`credential_host_not_allowed` rejects a credential request that covers a host off limits to every Bundle credential, such as one of Anthropic's own. The Claude Tag API (beta, for Claude Enterprise organizations only) returns it with status `400`, and the message opens with the offending field:

```text
{allowed_hosts or auth.token_endpoint}: includes a host that no credential may reach
```

Drop the host from the request.